**Besides the main `model` field, where else can a model name in my request break Claude Opus 5.6?**

Two beta features name other models, and each has its own limits when the request goes to Claude Opus 5.6.

- **Advisor tool (beta):** Use a supported advisor. The API rejects Sonnet models, Haiku models and Opus models before Claude Opus 5.
- **Fallback models (beta):** A `fallbacks` list (`Fallbacks` in C# and Go) may contain only permitted fallback models.

Breaking either rule can return a 400 error, even when `model` is correctly set to `claude-opus-5-6`. Review both settings during migration. For example, an advisor set to Claude Opus 4.8 or to any Sonnet model has to be replaced.